**Q: Hi! I wrote a little script that scrubs secrets from shell commands. Where do I register it in Claude Code so my teammates get it too?**

Hooks are registered in a settings file. Put this one in `.claude/settings.json` and commit it, and your team shares it. Here is a PreToolUse guardrail, meaning a hook that fires before a tool call, watching the Bash tool:

```json
{
  "hooks": {
    "PreToolUse": [
      {
        "matcher": "Bash",
        "hooks": [
          {
            "type": "command",
            "command": "${CLAUDE_PROJECT_DIR}/.claude/hooks/redact-secrets.sh",
            "args": []
          }
        ]
      }
    ]
  }
}
```

The `matcher` selects the Bash tool, and `command` points to your script, here `.claude/hooks/redact-secrets.sh`. Make the script executable with `chmod +x`, then run `/hooks` to check that the hook is registered.